A technology consultant is drawing up an inventory of what each Claude plugin exposes for an advisory firm that hired her. For every plugin she needs a count of its tools and a quick way to sort them.

The Zocks listing in the Claude marketplace names eight tools. Each name begins with a prefix, and the prefixes fall into three groups:

- `contacts`, two tools: `contacts_search_contacts` and `contacts_get_contact_details`
- `meetings`, three tools: `meetings_list_past_sessions`, `meetings_list_upcoming_sessions` and `meetings_get_transcript`
- `ai_results`, three tools: `ai_results_list_results`, `ai_results_get_ai_result` and `ai_results_get_agent_result`

Her inventory row for Zocks, which connects Claude to the client data financial advisors rely on, therefore reads eight tools in total, split two, three and three across contacts, meetings and AI results.